**Is the beta only needed on the retry, once Claude has refused?**

*My plan: normal requests with no header, then add one when I redeem the credit.*

That plan won't work. Fallback credit needs a beta on both calls: the request that might be refused and the retry. The two can differ, chosen from these four:

- `fallback-credit-2026-07-01`
- `fallback-credit-2026-06-01`
- `server-side-fallback-2026-07-01`
- `server-side-fallback-2026-06-01`

Each of them makes a refusal carry the token fields, `fallback_credit_token` and `fallback_has_prefill_claim`, in `stop_details`. Only `fallback-credit-2026-07-01` adds the object form and the redemption outcome, which is the `usage.fallback_credit` object, so pick it when you want those. Note that Amazon Bedrock and Claude Models on Google Cloud (Google managed) answer `server-side-fallback-2026-07-01` with a 400 error.